**Am I right that nav-tieout takes the management fee and fund expenses out of P&L first, and only then applies the LP's percentage?**

Yes. In the capital account formula of the nav-tieout skill, part of the statement-auditor plugin in Anthropic's financial-services repository, the line for allocated net income or loss reads:

```
LP% × (realized + unrealized P&L − management fee − fund expenses)
```

Inside the parentheses, realized and unrealized profit and loss (P&L) are added together, and the management fee and fund expenses are subtracted. That net amount is multiplied by LP%, the limited partner's percentage. Carried interest is not part of this expression. The skill deducts the carried interest allocation on its own line of the capital account, and only if it crystallized in the period.